**Q: I'm submitting a batch of plugins to Anthropic's directory today, and a couple went in by mistake. If I withdraw those, do I get the slots back?**

Withdrawing doesn't free a slot. The limit is 10 submissions per 24 hours, and a withdrawn submission still counts toward it. If you have made 10 submissions in that window and then select **Withdraw submission** on two of them, all 10 still count.

This matters most for a repository that holds several plugins, because each plugin folder is its own submission in the developer portal at claude.ai/directory/manage. Withdrawal does take the mistaken entries out of scanning and review, and nothing from them is published.